**Q: Can prompt caching, adaptive thinking, an effort level and context editing all live in a single Claude API call, or do they conflict?**

They can share one request. The Claude Cookbook's cost optimization notebook (August 9, 2026) combines them with the Python SDK's beta method, since context editing is a beta feature:

```python
r = client.beta.messages.create(
    model=SONNET,
    max_tokens=4096,
    system=system,
    tools=TOOLS,
    messages=messages,
    cache_control={"type": "ephemeral"},
    thinking={"type": "adaptive"},
    output_config={"effort": "medium"},
    betas=betas,
    context_management={"edits": edits},
)
```

`cache_control` sits at the top level and turns on prompt caching, while effort goes inside `output_config`. `SONNET` is the notebook's Sonnet model. For context editing, `betas` is `["context-management-2025-06-27"]` and `edits` is a list such as `[{"type": "clear_thinking_20251015"}, {"type": "clear_tool_uses_20250919"}]`.